**When the named group isn't among a developer's IdP groups**

A developer can set a group in Claude Code's settings that their identity provider (IdP) never sends for them:

```json
{
  "attributionProject": "payments"
}
```

If the IdP omits `payments`, the Claude apps gateway logs the request's `spend.metered` event without a `billing_group`, and the spend drops out of that group's total. To confirm the mismatch, look up the developer through the admin API's `/effective` endpoint and check whether the `groups` array contains the exact value. The gateway flags this case with `billing_group_ignored: true`. The feature needs v2.1.327 or later on both gateway and client.